**Q: I'm brand new to Zoom development and I'm testing on a free account. How many API calls can I make before I get cut off?**

That depends on which endpoints you call, because Zoom sorts them into categories with separate limits. The rate-limits reference in the Zoom Plugin, a partner-built Claude plugin in Anthropic's knowledge-work-plugins repository, lists these main REST API limits for Free accounts:

| Category | Rate | Daily limit |
|---|---|---|
| Light | 4/sec | 6,000/day |
| Medium | 2/sec | 2,000/day |
| Heavy | 1/sec | 1,000/day |
| Resource-Intensive | 10/min | 30,000/day |

Every category on a Free account has both a short-window rate and a daily limit. Resource-Intensive is measured per minute, while the other three are measured per second.